A solo developer maintaining a Python web shop wants a helper that can write code for small fixes. He would like to define it once and call on it whenever a task comes up.

Claude Managed Agents (beta) handles this with an agent, a reusable, versioned configuration. In the Python SDK, with a `client` already set up, the call is `client.beta.agents.create`:

```python
agent = client.beta.agents.create(
    name="Coding Assistant",
    model="claude-opus-5-6",
    system="You are a helpful coding agent.",
    tools=[
        {"type": "agent_toolset_20260401"},
    ],
)
```

Here `name` and `model` are the two required fields, and `system` sets the persona. The `agent_toolset_20260401` entry turns on the pre-built toolset, which lets the agent write code, read files, search the web and more. The response includes the agent's `id`, which he references each time he starts a session.